**Q: A Claude Code session is running in the background and I want it in the terminal I have open now. Do I need its ID, or will the name do?**

The command is `claude attach <id|name>`, which attaches to a background session in the current terminal. With an ID it looks like this:

```bash
claude attach 7c5dcf5d
```

You can pass part of a running session's name in place of the ID, but that requires Claude Code v2.1.290 or later. On such a version, a running session named `auth-refactor` could be reached with a piece of its name:

```bash
claude attach auth
```

On an earlier version, use the ID.